`budget_tokens` and `max_tokens` are tied by one rule in the Claude API's legacy manual extended thinking: `budget_tokens` must be less than `max_tokens`, which leaves room for the response. Requests that use interleaved thinking are the exception. These fields for Claude Haiku 4.5 satisfy the rule:

```json
{
  "model": "claude-haiku-4-5-20251001",
  "max_tokens": 16000,
  "thinking": {"type": "enabled", "budget_tokens": 10000}
}
```

Claude 4.7 and later models do not support `type: enabled` and return a 400 error.